**Stopping and resuming a deployment: one permission or two?**

*I want an on-call tool that suspends a deployment and later brings it back. What does IAM check on Claude Models on Google Cloud (Anthropic managed)?*

Two permissions, one for each direction. The API calls these actions pause and unpause, and neither falls under the update permission:

```text
POST /v1/deployments/{deployment_id}/pause     deployments.pause
POST /v1/deployments/{deployment_id}/unpause   deployments.unpause
POST /v1/deployments/{deployment_id}           deployments.update
```

`deployments.update` authorizes that last route and nothing else. For your tool, `roles/claude.user` or `roles/claude.admin` works, since both predefined roles include all three permissions. `roles/claude.viewer` includes none of the three, and a caller missing a route's permission gets an HTTP 403 error.